**The `paused` state as the signal to retry an archive or delete**

`paused` is the agent state to wait for when a session won't archive or delete after a self-hosted Claude Managed Agents restore. That cleanup repeats forced stops, archives sessions that ended after the backup, and deletes again those you had deleted. `running` sessions refuse both operations, and an `idle` session holding a queued message can refuse the archive. Pause the agent and retry; interrupting the session could let it answer a queued message again. After the final archive and delete, unpause the agent if you read the agent list before the restore and neither noted nor archived it.